A property manager's maintenance bot began as a short Python script, and its developer now wants to run it as a service that redeploys several times a day. After a restart it could send the same work order twice.

The script follows the basic loop for a Claude Managed Agents session with async tools, which holds its records in memory:

```python
seen: set[str] = set()      # event IDs already handled
closed: set[str] = set()    # calls that have a result
asked = {}                  # custom tool calls awaiting a confirmation's echo
approved: set[str] = set()  # calls this client allowed
```

These survive a stream reconnect but vanish with the process. The loop is meant for one turn at a time, on a session that the same process created. To run each call once across restarts, the service records each call's event ID before starting it, and its result before sending it, in storage that outlives the client.